An infrastructure engineer has a company launcher program that starts Claude Code, and he wants sessions opened from the desktop app to start through it too. His organization runs Claude Desktop as a third-party (3P) deployment on Macs and on Linux servers reached over SSH.

The setting that fits is `claudeCodeProcessWrapperEnabled`, which Claude Desktop v4.23118.0 (2026-11-05) added for third-party deployments. It starts Code sessions through the `processWrapper` launcher named in Claude Code's managed settings, on the device or on the SSH host. His launcher must supply the inference credential, so he should confirm that it does before using the setting. The launcher is not used for sessions that run on Windows, in WSL or in Cowork.